Amara runs IT for a small game studio, and the developers have asked her to let Claude look after their GitHub pull requests. She starts setting up PR Steward, the Claude feature that watches pull requests, on the **Claude Ship** page at https://claude.ai/admin-settings/claude-ship. A message stops her:

**The GitHub connector is not enabled for your organization.**

The remedy is on a different admin page. Amara opens **Organization settings > Connectors** at https://claude.ai/admin-settings/connectors and turns on the GitHub connector for her Claude organization.

This is separate from another GitHub problem during PR Steward setup. When a repository is missing from the list after you click **Add**, the place to go is **Organization settings > Git providers**, where you install the Claude GitHub App. The connector message is resolved under **Connectors**.